**Curious what Claude does during the thinking phase. Is it looking things up somewhere?**

It's reasoning over what it already has. With thinking, the Claude Platform feature that gives Claude room to work before replying, Claude restates the problem, tests approaches, checks the results, and drops any path that doesn't hold up. The answer is then written from that work.

None of those steps brings in new facts. Claude's material is the same as it would be otherwise: your prompt, any tool results, and its training. If a question depends on, say, the contents of a log file, the thinking phase can analyze the log only once it has arrived in the prompt or as a tool result.